A participant's care may call for a medication, treatment or procedure that the trial prohibits, and the protocol should state what action follows in that case. Withdrawing the participant early is one example of such an action. The instruction to describe it is part of Section 5.3 Lifestyle Considerations in the NIH-FDA clinical trial protocol template for Phase 2 and 3 trials, which is an asset of the clinical-trial-protocol skill in Anthropic's anthropics/healthcare repository.